"Grow the circle" is the third behavior of a Claude Code champion, the engineer who encourages a team to adopt Claude Code. It means setting up a small number of lightweight, recurring habits, for example a dedicated channel or a weekly thread, so that momentum continues even when the champion's attention is elsewhere. The reasoning is that adoption resting on a single person is fragile, while adoption carried by shared habits keeps compounding on its own.